**Why GitHub write tools prompt on every call in Claude Desktop**

Approval prompts on each GitHub write in a third-party Claude Desktop deployment trace back to v3.6556.1 (2026-10-22) and the built-in GitHub connector. One tool keeps asking regardless of what `toolPolicy` allows and can only be blocked by it: `actions_run_trigger`. A second group began asking each time but, as of that version, could be allowed by naming the tool exactly in `toolPolicy` or by using `"*"`. The group consisted of `add_reply_to_pull_request_comment`, `pull_request_review_write`, `issue_write`, `sub_issue_write` and five write tools enabled through `toolsets`. The exemption for `pull_request_review_write` was removed in a subsequent release.